**`anthropic-version` and `Content-Type` on Create Invite**

`anthropic-version: 2026-10-21` and `Content-Type: application/json` are two headers in Anthropic's example request to the Claude API's Create Invite endpoint, which invites a user to an organization by email. The first gives the API version and is an optional string header for this endpoint. The second declares that the body, holding `email` and `role`, is JSON.

```bash
-H 'Content-Type: application/json' \
-H 'anthropic-version: 2026-10-21'
```

They are sent on a POST to `https://api.anthropic.com/v1/organizations/invites` alongside the `Authorization` header.